# Choosing where Claude's tool-calling code runs

Programmatic tool calling, in which Claude writes code that calls tools as functions, is a general pattern. Anthropic offers it as a managed Claude API feature, and you can also build it on your own infrastructure. Three approaches exist: client-side direct execution, self-managed sandboxed execution and Anthropic-managed execution.

**Start with Anthropic-managed execution** if you are on a supported platform and model and have no need to operate your own execution environment. Supported platforms are the Claude API, Claude Platform on AWS, Claude Models on Google Cloud (Anthropic managed) and Microsoft Foundry (hosted on Anthropic). A tool definition turns it on, there is no infrastructure to run, and it is safe by default. Anthropic takes care of containers, code execution and secure communication for tool calls, in an opinionated Python environment whose instructions are tuned for Claude. The code execution tool must be version `code_execution_20260120` or later.

**Pick client-side direct execution** when three things are true: the managed offering does not fit, your application can safely run arbitrary code, and you want the smallest possible implementation. Your application runs Claude's code locally, with no sandbox around it.

**Pick self-managed sandboxed execution** when the managed solution does not meet your requirements and security is critical. You get safe execution on your own infrastructure and full control of the environment. The cost is complexity in building and maintaining it, since both the infrastructure and the inter-process communication are yours to manage.

Both self-hosted options share a precondition, which is that Anthropic's managed version does not suit you. Between them, the deciding question is whether running untrusted code without a sandbox is acceptable.